**Get Bundle Domain (Claude Tag, beta Organization API)**

Get Bundle Domain is an endpoint of Anthropic's beta Organization API for Claude Tag, and it returns one Bundle Domain. A Bundle Domain allows or blocks requests in the sessions that can use a Bundle, where a Bundle is a set of instructions, Plugins, repositories, credentials and domains. The call is a `GET` request whose path carries two identifiers: `bundle_id` for the Bundle and `domain_id` for the Bundle Domain.

```
GET /v1/organizations/claude_tag/bundles/{bundle_id}/domains/{domain_id}
```